Late on launch night, a freelance developer opens the browser console on her client's booking site, where the embedded Zoom meeting refuses to start. She finds this message:

```
CompileError: WebAssembly.instantiate(): Refused to compile...
```

The browser support reference in the Zoom plugin, a partner-built Claude plugin in the anthropics/knowledge-work-plugins repository, treats this as a Content Security Policy (CSP) error for the Zoom Meeting SDK for Web. The fix is to add `'unsafe-eval'` to the policy's `script-src` directive, or `'wasm-unsafe-eval'` if the browser supports it. The reference's sample directive already includes the first option:

```
script-src 'self' 'unsafe-inline' 'unsafe-eval' https://zoom.us *.zoom.us dmogdx0jrul3u.cloudfront.net blob:;
```

Her site's header had neither keyword in `script-src`, so she adds `'unsafe-eval'` there and redeploys.